**Q: We're launching a new service next month and it has no alerts yet. What approach does Anthropic's On-Call Kit prescribe?**

The kit's ONCALL.md policy template says a new service gets conservative starter rules before launch. Claude proposes them by analogy to the closest existing service, and a human installs them. The policy rules out the alternative explicitly: coverage for a new service is "never a monitoring routine."

Its stated reason is "Coarse rules that cannot die silently beat clever monitoring that can." This fits the wider paging policy in the same file, under which deterministic alerts page humans directly and Claude stays out of the detection path. The values Claude draws on for its proposal are the paging criteria your team recorded in ONCALL.md.